**Finding a federation rule's conditions**

To see which conditions a Claude API federation rule evaluates before minting an OAuth access token, look for four fields in the example response of Update Federation Rule. Three are strings, `audience`, `condition` and `subject_prefix`, and the fourth, `claims`, is a map from names to string values. All four are nested in the object named `match`. On well-known shared issuers (GitHub Actions, GitLab, Buildkite, Terraform Cloud, Google), the rule must constrain tenant identity, and that requirement is re-checked on every update.